**Q: Our alert flags every Managed Agents turn span whose status isn't `OK` as a failure. Some have no status at all. Are those errors?**

They aren't. In the Claude API's OpenTelemetry spans, `OK` means the step completed, `ERROR` means it failed, and unset means it stopped without completing or failing. An `anthropic.session.turn` span, which covers the agent's work on a session thread for one trigger, has the status unset in two cases: when a `user.interrupt` event ends the turn, and when a new message ends the turn before the agent gives its final response. To catch failed turns, alert on `ERROR` rather than on everything other than `OK`.